Reviews, failure handling, awareness of the current date and a time limit are four properties a developer might want in a Claude Managed Agents (beta) dynamic workflow run. The developer doesn't write the workflow, so these are requested in words. A line such as this one changes what the agent builds:

```text
Take the current time inside the workflow and give the date and time to every agent.
```

It works because the agent composes the workflow from its instructions, which makes the system prompt the place to shape a run.